**Seven groupings under a five-dimension limit**

Requests to Claude's Usage and Cost Analytics API (beta) can group by five dimensions, yet a cost request can name seven at once. The cost-only dimensions `cost_type` and `token_type` don't count toward the limit, which leaves room for `model`, `context_window`, `service_tier`, `inference_geo`, and `speed`. Grouping by any of these structured fields is the replacement for a legacy cost report feature that the Analytics API lacks: `group_by[]=description` and its `description` string.